**Q: My scvi-tools run died with a memory error. A labmate thinks it's because I left every gene in the dataset. Is she right?**

She matches what the scvi-tools data preparation reference in Anthropic's Bio-Research plugin says: it gives "Too many genes" as the cause of a memory error, and the solution is to subset to highly variable genes (HVGs) first. The reference notes that scvi-tools works best with 1,500-5,000 HVGs. For multi-batch data it selects and subsets them like this, with `sc` being scanpy:

```python
sc.pp.highly_variable_genes(
    adata,
    n_top_genes=2000,
    flavor="seurat_v3",
    batch_key="batch",
    layer="counts"
)
adata = adata[:, adata.var['highly_variable']].copy()
```

In the reference's order of steps, this subsetting comes before the `setup_anndata()` call that registers the data for the model.